Editing `thinking.type` in a running Claude Messages API conversation carries two costs. First, messages that were cached miss the cache after the change. Second, thinking blocks kept from earlier turns remain billable as input, even when the new value turns thinking off, as `"disabled"` does on Claude Opus 5 at `high` effort or lower. The edit should be made between turns and not inside a tool loop.